# Questions about adding Claude to a Slack channel

Claude Tag is the feature that lets a Slack workspace talk to Claude by mentioning `@Claude`. These answers assume that the Claude app is already installed in the workspace.

**How do I bring Claude into a channel?**
Type `/invite @Claude` in the message box of the channel. Slack confirms with "Claude was added to #channel", or reports that Claude "is already in this channel". After either message, mention Claude again.

**Why did Slack say "/invite is not supported in threads. Sorry!"?**
You sent the command as a thread reply, and Slack doesn't accept `/invite` there. Leave the thread and use the channel's message box.

**What if Slack says "You don't have permission to invite people to this channel"?**
The channel or the workspace limits who may add people. There are two ways forward. Open **Channel details** → **Agents & apps**, select **Add**, and choose **Claude**; some Slack versions label that tab **Integrations**. Alternatively, ask a person who can add people to the channel to add Claude for you.

**Claude is in the channel, so why does it say "Claude isn't on in this channel yet"?**
A notice that starts this way means that setup of Claude Tag is unfinished. The fix needs the admin who manages your organization's Claude account at claude.ai.

**Does each person in the channel need a Claude seat?**
No. A sender needs no Claude account or seat to mention Claude in a channel, and by default anyone in the workspace can do it. The exception is an organization that uses the member access setting to restrict use, in which case members outside the restriction are declined.